# Three briefs, three web settings: case studies for Claude Managed Agents in PHP

The agent toolset in Claude Managed Agents includes two web tools, `web_fetch` and `web_search`. The deciding test for `enabled: true` is whether the job, as described, needs the web. Code below assumes PHP SDK 1.0.0 or later, with classes imported from the `Anthropic\Beta\Agents` namespace:

```php
use Anthropic\Beta\Agents\BetaManagedAgentsAgentToolset20260401Params;
use Anthropic\Beta\Agents\BetaManagedAgentsAutoPolicy;
use Anthropic\Beta\Agents\BetaManagedAgentsWebFetchToolConfigParams;
use Anthropic\Beta\Agents\BetaManagedAgentsWebSearchToolConfigParams;
```

**Brief 1: "An assistant for whatever our developers throw at it."** This job is open-ended, so both tools stay disabled, and the developers are told how to switch them on. Each tool has its own config class, which means two entries rather than one:

```php
configs: [
    BetaManagedAgentsWebFetchToolConfigParams::with(enabled: false),
    BetaManagedAgentsWebSearchToolConfigParams::with(enabled: false),
],
```

**Brief 2: "Fetch these five changelog URLs and summarize them."** The description calls for fetching pages, which justifies enabling `web_fetch`. It says nothing about searching, and the tools are configured independently, so search remains off:

```php
configs: [
    BetaManagedAgentsWebFetchToolConfigParams::with(enabled: true),
    BetaManagedAgentsWebSearchToolConfigParams::with(enabled: false),
],
```

**Brief 3: "Rename these functions across the repository after hours."** Nothing in the brief involves the web, so the settings match Brief 1. The notable detail is that no person is present. If the toolset uses the `auto` permission policy, a tool call can pause for approval, and the application's event loop should answer `deny` for each pause in this unattended run. Sending `allow` to every paused call is ruled out, however much faster it would make the job.